`allowed_hosts` is one of several controls that apply in a Claude Managed Agents session when web search and web fetch are restricted. The organization's web settings in the Console apply too. The domain restrictions themselves are `allowed_domains` and `blocked_domains`, which are subject to rules and have validation errors associated with them. Changes made in the middle of a session are part of the same topic.